**My understanding is that PDF Tools doesn't upload my files to some outside PDF service. Have I got that right?**

Yes, with one qualification. PDF Tools, the Claude marketplace plugin, reads, renders, edits and saves files on your machine and does not upload them to a separate PDF service. The qualification concerns what it hands back to the application and model: text, images or metadata returned through MCP may be processed under the data terms of the host or model provider you selected. A page render or extracted passage sent for analysis falls under those terms. In Claude Desktop, you also choose which folders PDF Tools may read from or write to.